Anthropic's `k12-lesson-differentiation` skill says of revisions that "stale prose is the most common consistency failure." Stale prose here means sentences that still mention the old context, names or numbers after a change. Once Claude has edited `differentiation.json`, the baseline file behind the teacher plan and the three tier documents, the skill has it re-read every document and fix each such sentence.